**Scope** is the step in the Google Admin console that determines who is covered when an administrator allows the Claude Console app for Claude Models on Google Cloud (Anthropic managed). Leaving the top organizational unit selected covers everyone. To cover the people with `roles/claude.admin`, click **Select org units**, click **Include organizations**, select the checkbox for each organizational unit those people are in, and click **Select**. Either way, click **Continue** afterward.